**Credential precedence reference: Anthropic Terraform provider**

`profile`, `api_key`, and `auth_token` are the provider-block arguments that give the Anthropic Terraform provider a credential directly, and they outrank every other option. When none of them is set, the provider continues down a fixed list and stops at the first match:

| Rank | Source of the credential |
| --- | --- |
| 1 | `profile`, `api_key`, or `auth_token` in the provider block |
| 2 | `ANTHROPIC_API_KEY` |
| 3 | `ANTHROPIC_AUTH_TOKEN` |
| 4 | The profile that `ANTHROPIC_PROFILE` names |
| 5 | The federation environment variables |
| 6 | The active profile |